`permissions.deny` and `permissions.ask` rules come before allow rules in Claude Code when a computer's managed settings combine with Enterprise Admin Console settings for a signed-in developer. It doesn't matter which of the two sets each rule comes from. The console has no way to remove the computer's allow rules, which apply after sign-in from Claude Code 2.1.337, so an admin limits one by adding a deny or ask rule to the console's JSON.